Priya runs IT for an architecture firm whose staff use Claude Desktop through the company's LLM gateway. The gateway exposes a routing alias, and the model behind it accepts about half a million tokens. Even so, long sessions summarize themselves near 200K tokens.

This happens because a Claude Desktop session can't read the real context window through a gateway. For a model ID that it doesn't recognize, such as an alias whose `inferenceModels` entry doesn't set `behavesAs`, it assumes 200K tokens. To declare a window other than 1M tokens, Priya sets the environment variable `CLAUDE_CODE_MAX_CONTEXT_TOKENS` to `500000` in the `env` block of Claude Code managed settings on each device. The value covers every such unrecognized ID, so it should match the smallest window among their models. New managed settings can replace Claude Desktop's policy, including the sandbox, so she follows the "Add a key to Claude Code managed settings" procedure.